**Q: We're thinking about building a product feature on a Claude API beta. Once it's behind an `anthropic-beta` header, it's basically stable and billed like everything else, yes?**

Don't count on either assumption. Claude API features that you enable with the `anthropic-beta` header, or the SDK's `betas` parameter, are experimental, and four risks come with them:

* They may change in breaking ways, though such changes come with notice.
* They may be deprecated or removed.
* Their rate limits or pricing may differ.
* Some regions may not have them.

For your product, that means code written against a beta might need updating after an announced change, and that cost, throughput and regional availability need checking for the specific beta you plan to use.